**We're planning one Claude Tag gateway for each of our six internal teams. Is there a cap on how many we can register?**

Yes, and six is over it. On Claude Tag's **Federated agent access** page, an organization can register up to 5 addresses. Gateways, the services you run between Claude and your internal systems, don't have that allowance to themselves: gateway addresses and authorization-server audience addresses count together toward the same 5.

For example, an organization that has already registered two authorization-server audience addresses has room for three gateways. Count both kinds before you decide how many gateways to deploy.